Reusing a message request for a token count mostly works on the Claude API, since system prompts, tools, images and PDFs carry over in the same structure. Before doing so, check for three things: any server tool besides the advisor tool, the MCP connector, and an image or document block sourced by `url` or `file`. The Messages API allows all three, but `messages/count_tokens` refuses a request containing any of them and returns `invalid_request_error`.